A `workspace_rate_limit` object is what Claude's Rate Limits API (Admin API) returns from `POST /v1/organizations/workspaces/{workspace_id}/rate_limits/{rate_limit_id}`. It is the updated group's entry, with the same shape as one item in the workspace list endpoint's `data`. Its `limits` field shows the overrides the workspace holds on that group once the change is made. A limiter type that was cleared is omitted, and the array is empty if the group has no overrides left.